Picture three scheduled runs on Claude Managed Agents (beta). The first closes tickets in an external system and produces nothing else, so it starts with `user.message`. The second writes a report and emails it; delivery does not alter the fact that an artifact was made, so it keeps an outcome, a goal graded against a rubric. The third escalates tickets and also builds a dataset. There the artifact settles the choice, which makes `user.define_outcome` the right event.